Email Security is the inbox-focused part of Doppel, a social engineering defense platform powered by Claude. The Claude Marketplace listing for Doppel describes it as "self-healing email security" that defends the inbox. By the listing's account, it catches sophisticated threats and takes them down, and it does so while keeping business moving.